Session threads divide up a multiagent session in Claude Managed Agents, with every agent working in a thread of its own. Four operations are available to you on these threads: list, stream, interrupt and archive. The feature is part of multiagent orchestration, which lets a session's agent hand work to other agents as subagents or in workflows and consult an advisor model.